**`/invite @Claude`**

The Slack command `/invite @Claude` adds Claude to a channel for Claude Tag, where people mention `@Claude` to get replies.

```
/invite @Claude
```

Type it in the channel's message box. Slack rejects it in a thread reply with "/invite is not supported in threads. Sorry!" When it works, Slack posts "Claude was added to #channel", or says Claude "is already in this channel". Mention Claude again after either message.